"Was it throttled, swamped, or just slow?" The on-call engineer for a freight-routing agent wants alerts that tell these cases apart whenever the second-opinion model gives no answer.

The agent runs on Claude's Messages API with the advisor tool (beta header `advisor-tool-2026-03-01`). The executor model handles the task, and Anthropic runs the advisor model server-side as a separate sub-inference when the executor asks for guidance. If that sub-inference fails, the `advisor_tool_result` block holds an `advisor_tool_result_error`, and three of its `error_code` values cover capacity and timing:

- `too_many_requests`: the advisor sub-inference was rate-limited.
- `overloaded`: it ran into capacity limits.
- `execution_time_exceeded`: it timed out.

The engineer can map each code to its own alert. In all three cases the request still succeeds and the executor continues without further advice, so the alert has to read the result block and cannot rely on the HTTP status.